**Capping what an agent run can cost**

Say you expect a run to cost about $5 and want a limit that matches. In the Claude Managed Agents beta, you would enter the amount as "500", because the unit is cents and not dollars. Apply a cap like this to every session and every deployment, basing it on the expected cost of a run. The setting is `budget`, capitalized as `Budget` in the C# and Go SDKs.